**Q: Do I have to tell Claude which MCP server to use in every prompt? That sounds tedious.**

Normally you don't. In a Claude Code session, Claude picks relevant tools on its own, so a Model Context Protocol (MCP) server usually doesn't need to be mentioned.

Naming it is useful when you want certainty, such as when testing a server you just added. Another tool, like web fetch, might be able to answer the same question, and naming the server guarantees the request goes through it instead. If you registered the Claude Code documentation server as `claude-code-docs`, start a session with `claude` and try:

```text
Use the claude-code-docs server to look up what MCP_TIMEOUT does
```